Landing straight in the organization's Claude workspace without an error, after clearing claude.ai browser cookies and signing in through SSO, is what an affected person should experience once Google Workspace sends matching emails. The admin also compares sampled provisioning log entries with the email format SSO uses. When SCIM shows updated emails yet login still fails, rogue free organizations or ghost accounts (seats provisioned under the wrong email) are the things to look for. These checks verify an SSO/SCIM email mismatch fix for Claude Enterprise plans and Console organizations that use SCIM provisioning.